A connector is the preferred way to use an outside service from Claude Science, the beta feature on paid Claude plans, whenever the service has one. Some services let you sign in through a connector instead of supplying an API key. Its advantage is that it doesn't place a key anywhere that code can read it.